**When Claude Code warns that a credential could remain in the config file**

An account or API key can be left behind in Claude Code's config file, and Claude Code has a warning for that possibility. The command it tells you to run is the following:

```
claude auth logout
```

The full text of the warning, which Claude Code counts among its authentication errors, is `Your account or API key may still be in the config file. Run claude auth logout.`